A tech lead at a logistics company has several AI agents upgrading different services in one repository at the same time. Two of them rewrote the same configuration file in incompatible ways, and she wants to know whether that was bad luck.

Anthropic's April 10, 2026 post "Multi-agent coordination patterns" describes it as a known weakness of agent teams, the pattern in which a coordinator spawns long-lived workers that claim tasks and proceed autonomously. Teammates already can't easily share intermediate findings, and the coordinator already has difficulty detecting completion. Shared resources compound both problems: on a common codebase, database or file system, two teammates may edit the same file or make incompatible changes.

According to the post, the pattern requires careful task partitioning and conflict resolution mechanisms. She needs to divide the work so that assignments don't overlap, and to provide a way of settling the collisions that remain.